The SDK, the `ant` CLI, and the console are ways into a self-hosted Claude Managed Agents server. Applications, meaning your own code and scripts, reach the server with the SDK or the `ant` CLI. People use the console, a webpage at the server's address. They sign in to it through your identity provider, and from there they create agents and run sessions.